Lena manages a line of yoga mats and suspects that a rival's product page is stronger than hers. She wants to look at her own page, set it beside others and get a picture of the competition while working in Claude.

Extracting insights from listings is among the uses that the Helium 10 plugin for Claude describes in the Claude marketplace. Its tools for listings, competitors and profiles include:

- `compare_listings`
- `get_listing_details`
- `get_listing_score`
- `get_competitor_overview`
- `get_brand_seller_profiles`

Three of these names refer to listings: one to comparison, one to details and one to a score. For the rival, `get_competitor_overview` is the tool named for competitors, and `get_brand_seller_profiles` is the one named for brand and seller profiles. To use the plugin, Lena needs an active Helium 10 Diamond plan, as lower-tier Helium 10 accounts are not supported.